**Do I have to create a real `/memories` directory at the root of my server?**

I'm new to this. Claude's memory tool keeps sending paths like `/memories/rules.md`, and I'd rather keep the notes in a database.

**Answer:** A database works fine. When Claude uses the memory tool in the Claude API, it names each note with a path such as `/memories/rules.md`, but that path is only a label, not a real place. You decide where your code actually stores each note, whether in a folder on your disk or in a database. Your handler matches the label Claude sent to your chosen storage. Check every path before acting on it, because a path can lead out of the memory folder to other files.